A small data team has three working programs: one in TypeScript, one in Python and one in a third language. They would like all three to run as serverless cloud programs on Apify, starting from the code they already have.

The `apify-actorization` skill in the Apify plugin for Claude is built for this. It converts existing projects into Apify Actors, which are Apify's serverless cloud programs, and the route depends on the language:

- JavaScript/TypeScript projects are converted through the SDK with `Actor.init/exit`.
- Python projects are converted through an async context manager.
- Projects in any language can be converted through a CLI wrapper.

For this team, the TypeScript program takes the SDK route and the Python program takes the async context manager route. The program in the third language can use the CLI wrapper, because that route is open to any language.